Tunde ships small improvements to his data-cleaning plugin every couple of weeks. Reviewing his repository before the next release, he notices that the number in the plugin's `plugin.json` file hasn't moved since the day it was first listed in the Claude directory, and he wonders whether it matters to people who already installed it.

It does. When a listed plugin sets `version` in `plugin.json`, installed copies use that value to tell that an update exists. A developer who sets it should therefore raise it with each release.

His routine becomes two steps: raise `version` along with the other changes, then push to the branch or tag the directory tracks for the plugin. The directory runs its validation and security scan on the new commit and shows the outcome as a new version on the plugin's page in the developer portal.